**Q: Where do I actually keep my own encryption key for Claude, and does it cost anything?**

The key stays with a cloud provider. Anthropic's customer-managed encryption keys (CMEK) work with a key held in one of three key management services:

- AWS KMS
- Google Cloud KMS
- Azure Key Vault

As for cost, the provider hosting the key might charge you for it, so check with that provider. The key remains in whichever service you choose and Anthropic keeps no copy. Anthropic calls the service when it needs to wrap (encrypt) or unwrap one of the data keys that encrypt your stored data.